Separate workspaces are how an organization limits Enterprise Frontier Safeguards (EFS) to part of its Claude Platform traffic. EFS is the beta form of Zero Data Retention for eligible organizations using Claude's most capable models, and once it's in effect for a workspace it covers all requests to all models there. Traffic meant for EFS therefore goes to a workspace configured for it, and the remaining traffic goes to another workspace. EFS isn't HIPAA-eligible, so protected health information must not be sent to the EFS workspace.